# Design note: outbound traffic in a self-hosted Agent Proxy deployment

Claude Code's self-hosted Agent Proxy (public beta) runs on a dedicated Linux VM or in a Kubernetes pod. Self-hosted runners are pointed at it, so it becomes the route by which sessions reach allowed hosts and runners reach the Anthropic API. That role gives each machine a different egress policy.

**Runners are closed by default.** A runner's one outbound destination is the proxy, subject to the exceptions in the runner egress rule. The internet, internal hosts, DNS, and cloud metadata are blocked for the runner's user or pod. A direct connection to the Anthropic API is blocked too, with two exceptions: runners that register directly, and a proxy rollback.

**The proxy is open by default.** It may reach any destination you don't block, and you should block internal ranges that sessions have no need for. Teams that use an allowlist must keep:

- each host and port that sessions call, including Anthropic hosts allowed by default
- DNS and the machine's OS update mirrors
- `claude.ai` and `downloads.claude.ai`
- cloud services the proxy uses
- the Anthropic API on port 443

**The orchestrator has its own path.** Used for on-demand runners, it needs the Anthropic API on port 443, DNS, and whatever your platform requires to start runners. If you limit its egress, block other destinations. Inbound, it takes only probes and monitoring on its health port, which is 8080 unless `--health-port` changes it.

**Requests must arrive intact.** Whether the proxy reaches the Anthropic API directly or through a corporate egress proxy, no device on the way may remove headers or query parameters.